`/doctor` in Claude Code became a full setup checkup that can both diagnose and fix issues in version 2.1.205, which also made `/checkup` its alias. Version 2.1.206 gave it another check, one that proposes trimming checked-in `CLAUDE.md` files by cutting content Claude could derive from the codebase. Earlier, version 2.1.203 had removed the "claude command missing or broken" warnings from startup and moved them into `/doctor` and `/status`.